The legal-response skill in Anthropic's legal plugin answers vendor legal questions from templates unless an escalation trigger, a condition that rules out a templated reply, is present. Its vendor-specific list has five entries: the question involves a dispute or potential breach; the vendor is threatening litigation or termination; the question involves regulatory compliance and not just contract terms; the response could create a binding commitment or waiver; or the response could affect an ongoing negotiation.